# Design note: tearing down Terraform-managed access to an EFS bucket

**Context.** Enterprise Frontier Safeguards (EFS), in beta on Claude Platform, can write to a customer-owned Amazon S3 bucket through IAM roles. This note covers the last step of retiring a bucket whose roles were created with Terraform. Roles are removed with the same tool that made them, so Terraform does the work here.

**Rejected approach.** Running `terraform destroy` without `-target` accomplishes nothing. The key, the bucket, the bucket's settings and its bucket policy all carry `prevent_destroy`, so the command fails with every resource intact.

**Chosen approach.** The Terraform file's header contains a removal command that takes out only the roles and their policies, which keeps the data.

1. Change to the folder that holds the bucket's Terraform file.
2. Run the header's command with the setup-time region and values. Terraform will warn about `-target`.
3. Read the plan. Only `aws_iam_role` and `aws_iam_role_policy` resources should appear.
4. Type `yes`.

**Data left behind.** Removing access doesn't clear the bucket. Sealed Safety Data remains until the owner deletes it, and lifecycle rules continue to expire any Transcripts and Safety Cases until those rules are changed.

**Risks.** A later apply in the same folder recreates the roles. Until the roles exist again, the bucket shouldn't be selected for any workspace. A successful save is no proof of access: on Claude Platform on AWS, or when the roles have fixed names, Anthropic doesn't check a Draining bucket (one that a workspace used before but none uses now) ahead of the save, so the save can go through although Anthropic can't write there.

**Ownership.** Since a workspace has used this bucket, its name, KMS key and IAM roles should be treated as tied to the organization.